The "Shipping a tool" checklist in CONTRIBUTING-skills.md, a template in Anthropic's single-agent-loop-kit repository, covers a tool's scope, output and description with these items:

```markdown
- [ ] It does one thing a user wants, not one thing an API offers.
- [ ] It returns raw data.
- [ ] Its description says when to use it, and does not overlap with another tool's.
```

Scope is thus drawn from the user's need and not from the shape of the underlying API.